**My user already pays for a Claude subscription. Is that enough to link and cover their API usage in my product?**

*First time building on Claude Platform, so I may be mixing up the account types.*

A subscription alone isn't enough. Linked billing, a beta feature of Claude Platform OAuth, requires the customer's Claude organization to pay Anthropic directly for its API usage, either with prepaid credits or through invoiced billing. An organization that has only a Claude subscription, with no Claude API access of its own, is ineligible and can't link your app.

To serve that user, send their requests as ones you pay for: set `bill_to` to `self` or omit `billing_policy`. That fallback is unavailable if Anthropic has limited your organization to billing customers.